**MCP Registry: preview status**

The MCP Registry, where publishers list Model Context Protocol (MCP) servers described by a `server.json` file, is currently in preview. It has not reached general availability, and until it does, breaking changes or data resets may occur. Anyone who runs into a problem with the MCP Registry is asked to report it on GitHub at https://github.com/modelcontextprotocol/registry/issues.